**We run self-hosted runners with Claude Tag. Does removing a channel clean up the files on them, and is anything else left behind?**

Files on your self-hosted runners can remain after a channel removal, and they aren't the only leftovers. These can also stay:

* Workspace notes that Claude saved from the channel
* Some sessions that were restarted or expired, with their transcripts
* Artifacts that a person now owns, or that were published before the channel got its current ID
* The memory and other data of a channel shared across an Enterprise Grid

So removal, whether done in claude.ai or through the Claude Tag API (beta, Claude Enterprise organizations only), doesn't guarantee full erasure. The Claude Tag documentation covers other options under "Delete data or request deletion".